**Reading Claude file metadata with a gcloud access token**

With a Google Cloud project, a workspace ID and a token printed by gcloud, a developer can look up the metadata of a Claude file. Both the project and the workspace are written into the URL path, and the token goes in the `Authorization` header:

```bash
curl https://claude.googleapis.com/v1/projects/$ANTHROPIC_GOOGLE_CLOUD_PROJECT/locations/global/workspaces/$ANTHROPIC_GOOGLE_CLOUD_WORKSPACE_ID/invoke/v1/files/$FILE_ID \
    -H 'anthropic-version: 2026-10-21' \
    -H "Authorization: Bearer $(gcloud auth application-default print-access-token)"
```

That request is how the beta Get File Metadata endpoint is called on the Anthropic-managed Google Cloud offering.